**For a harness that trims old turns, is stripping thinking myself better than sending `drop_block`? And are those my only choices on the Claude API?**

The two are equivalent in effect. Truncating old turns fails preserved thinking's prefix check, which needs the conversation before a replayed `thinking` block unchanged. If you keep the window, either strip the retained turns' thinking as a deterministic, recorded strip, or send `drop_block` (a `prefix_mismatch_behavior` mode). Measure the impact whichever you pick.

You have other options that replace the window. One is server-side compaction or context editing. Another is simple compaction, where you send a summary plus the new turn and nothing older. The `compact-2026-09-04` beta adds on-demand compaction, which keeps the thinking provided the window summarizes rather than only drops.